**I'm writing test questions against a live workspace where data keeps changing. How do I stop my expected answers from going stale?**

Build the questions on things that are finished. Anthropic's mcp-builder skill, in its guide to evaluating MCP servers, requires answers to be stable or stationary, and it points you to old content: conversations that have ended, projects that have launched, questions that were already answered. The guide calls these "closed" concepts, meaning they will always return the same answer. A question may also name a fixed time window, which insulates it from data that shifts later. Rely on context that is unlikely to change. One example the guide gives: when a question asks for a paper's name, make it specific enough that the answer can't be confused with papers published afterward.